Because a shipyard runs its Slack conversations with Claude on its own pool of runner machines, the developer of its engineering-notes archive assumes that those conversations will be listed with the ones from staff laptops. She searches there and finds none.

The Compliance API, for Claude Enterprise organizations, splits sessions into two families. Local session endpoints return sessions that run on users' machines. Remote session endpoints return Cowork sessions started on claude.ai web or mobile and Claude Tag sessions started in Slack, which run in Anthropic-managed cloud environments. Claude Tag sessions on a self-hosted runner pool belong to the remote family too.

She lists them with `GET /v1/compliance/apps/sessions/remote` and fetches each transcript with `GET /v1/compliance/apps/sessions/remote/{session_id}/messages`, using a Compliance Access Key with the `read:compliance_user_data` scope. Coverage of some products is in beta.